A military-history writing aid built in C# occasionally comes back from a very long session with no prose and no recap. The developer's logs show a stop reason that the condensing logic did not expect: `refusal`.

This happens in threshold compaction (beta Claude Messages API, header `compact-2026-01-12`) when `pause_after_compaction` is on and safeguards block the summary. The API pauses anyway. The response includes a `compaction` block, but its content is `null`, and the stop reason is `refusal` rather than `compaction`. The policy category, if there is one, appears in `stop_details`. C# and Go name that field `StopDetails`, while Java and PHP use `stopDetails`.

The writing aid can log `StopDetails` for diagnosis, allowing for the absence of a category. Since no summary exists to stand in for the conversation, it must keep the original messages when it continues.